# Lookup reference: who is told, and about what

The clinical-trial-protocol skill in Anthropic's anthropics/life-sciences repository assigns notification duties for several events in protocol Section 10. They are arranged here by recipient.

**FDA.** For IND/IDE studies (investigational drugs or devices), FDA is notified of early termination within the timeframe the regulations require. It later receives the final study report.

**Institutional review board (IRB).** The IRB learns of an early termination immediately, along with the reason, and receives the final report. It is also sent the amended informed consent form whenever a protocol amendment adds new risks, and it is told of any confidentiality breach.

**Participants.** All enrolled participants get a letter explaining an early termination. After an amendment with new risks, re-consent is required, so currently enrolled and new participants sign the updated form. A confidentiality breach is reported to participants if they are identifiable.

**Investigators and sites.** Every site is notified when the study ends early.

**Sponsor.** Confidentiality breaches are reported to the sponsor. The skill also requires that mitigation measures be implemented after a breach.

**ClinicalTrials.gov.** On early termination, the study status is updated to "Terminated" and the reason is given.

**Privacy authorities.** A breach goes to the relevant authority. For HIPAA, the US health privacy law, that is OCR (the Office for Civil Rights). For GDPR, the EU's General Data Protection Regulation, it is the supervisory authority.